**Questions and answers on safety data in the clinical-trial-protocol skill**

These answers describe the statistical plan generated by the clinical-trial-protocol skill in Anthropic's life-sciences repository.

*Which vital sign values count as outliers?*
The plan counts values outside normal ranges, with systolic blood pressure above 180 mmHg (SBP >180 mmHg) and heart rate above 120 bpm (HR >120 bpm) as its examples. It also gives mean and standard deviation (SD) per time point, and mean change from baseline with a 95% confidence interval.

*What cardiac thresholds are tracked?*
When ECG or cardiac assessments apply, the plan reports the frequency of a QTc interval >480 ms or a QTc increase >60 ms. For left ventricular ejection fraction (LVEF), it counts declines >10% or values <50%. Both measures also receive mean, SD and change from baseline.

*Who carries out planned interim analyses?*
The Data and Safety Monitoring Board (DSMB) does. Investigators and the sponsor remain blinded, and the board's recommendation is to continue, modify or terminate. After an early stop, the reason, results and analyses conducted are reported.

*Where can one participant's adverse events be found?*
They appear in the appendix listings of section 9.4.8. Adverse events are listed in full, with separate listings for serious events, events leading to discontinuation, and deaths with narratives. Other listings hold demographics, concomitant medications, laboratory data, efficacy endpoints and protocol deviations. The order is treatment group, then subject ID, then visit or date. The listings back up the summary tables, are available for regulatory inspection and help reveal individual patterns.